**What's in the `/` list in Claude Desktop's Code tab? Only built-ins?**

And after I pick something, where does my actual request go?

**Answer:** Built-in commands are only one of four groups. The slash command list, which you reach by typing `/` in the prompt box or through **+** and **Slash commands**, contains:

- built-in commands
- your custom skills
- project skills from your codebase
- skills from any plugins you have installed

Selecting an entry places it, highlighted, in the input field. Your request goes right after it: type the task following the highlighted entry and send the message as usual. A skill that came with a plugin and a skill from your codebase are therefore invoked with the same steps.